A solo developer of a budgeting browser extension is about to give an agent the GitHub credential he uses for everything, because he doesn't know which permissions the agent actually needs.

For the GitHub token used with Claude Managed Agents (beta), the rule is the minimum required permissions. The scopes by action are:

| Action | Required scopes |
| --- | --- |
| Clone private repos | `repo` |
| Create PRs | `repo` |
| Read issues | `repo` (private) or `public_repo` |
| Create issues | `repo` (private) or `public_repo` |

If the extension's repository is private, cloning it, opening pull requests and handling issues all call for `repo`. For a public repository, `public_repo` is enough to read or create issues, but creating pull requests still lists `repo`.

He should create a fine-grained personal access token limited to what the task requires, and avoid any token with broad access to his GitHub account.